The alts-brief skill in Anthropic's Claude for Financial Advisors plugin bars every platform's disclaimer, terms and disclosure text from the brief, whether quoted, paraphrased or summarized. The ban also covers the disclosure pages of a statement or export that the advisor hands over. Claude is told never to write disclaimer text itself and never to carry wording forward from another brief. The skill's reason is that a platform's terms are its own and change when it chooses, so a copy can go out of date.